**Two `external_key.failed` events for the same key, no recovery in between. Should I ignore the second as noise?**

Don't discard it. Either encryption key event from organization webhooks (beta on the Claude API) can be missed, so the sequence you receive can have holes. `external_key.failed` might come twice in a row, and `external_key.recovered` might come with no `external_key.failed` before it. The recovery can go missing, for instance, when no request uses the key within about a day of the last refusal.

Handle each event on its own instead of requiring a fail-then-recover pattern. Return `2xx`, validate the customer-managed key through `POST /v1/organizations/external_keys/{external_key_id}/validate` with the event's `data.id`, and act on the `status` you get back.